**Q: I lose half of Monday morning scrolling through Slack and email to find out what happened last week. Can Claude do that catching up for me?**

Yes, Claude can turn the week into a company newsletter. Once it has access to your company tools, such as Slack, Google Drive and Gmail, Claude reads across your channels, identifies what matters to you, and packages the news as a publication-style digest, meaning a summary laid out like a real publication instead of a pile of messages. You tell it which week to cover and which channels or topics you care about. The result is that you spend minutes on curated reading instead of hours catching up across channels and platforms.